**Q: I maintain our platform, and I figured an Important finding from Claude's review would stop the merge automatically. Is that how it works?**

It isn't. Findings from Claude's pull request review do not approve or block a PR on their own, and that includes findings ranked Important. Branch protection still requires approval from a code owner, and the tech lead sets that human threshold. If you want to gate merges on findings, you have something to build on: the check run publishes the severity counts as a machine-readable tally. As a platform engineer, you can read those counts and base a merge gate on them. The code owner's approval remains required alongside any gate you add.